Writing a setup script for new teammates, Henrik, a lead developer at an online music academy, has already covered the package installs for their Linux video client. He asks himself whether any folders have to exist before the work begins.

One more belongs in the script. The Linux Session Join Pattern guide, in the partner-built Zoom plugin of Anthropic's knowledge-work-plugins repository, creates a log directory as one of its prerequisites for the Zoom Video SDK:

```bash
# Create log directory
mkdir -p ~/.zoom/logs
```

The path is `~/.zoom/logs`: a `logs` folder inside a `.zoom` folder in the user's home directory. In the guide this command is the last of the prerequisites. It comes after the system dependencies installed with `apt` and after the extra audio setup for headless Linux, so Henrik puts it at the end of his script too.